The clinical-note-extract skill in Anthropic's anthropics/healthcare repository follows four steps, and the path is identical for one note or many. It defines the schema, extracts with one isolated worker per note, validates with a span check (confirming each cited passage is in the note) plus each field's `check`, and then reports.

```
1  Define schema   — references/01-define-schema.md
2  Extract         — workflows/extract-batch.js (one isolated worker per note)
3  Validate        — span check + run each field's `check`
4  Report          — references/03-review.md
```